Real customers of a car-wash booking bot on Claude Fable 5.1 pick a slot and leave. The engineer replayed genuine traffic, found almost no reasoning in it and no failures, and is about to write "passed" in a status update.

"Low exposure" is the accurate wording. Claude Fable 5.1 has preserved thinking: the Claude API checks each replayed `thinking` block against the conversation recorded in its `signature`, and an edit to an earlier turn breaks the blocks after it. When production traffic really carries little thinking, few blocks reach that check. The missing breaks then describe the traffic, and the code that builds requests remains untested.

The update should report that finding about exposure. For a real verdict, the engineer can make a dedicated capture using tasks that need reasoning or a raised `output_config.effort`, leaving the rest as production sends it.